# Design note: parent columns for a dashboard built on Claude Compliance API activities

This note plans a table fed by `GET /v1/compliance/activities`. Each row has a subject column and a context column, and the mapping depends on the activity type.

**Artifact type activities.** An artifact type is defined by a published template artifact, such as the design-system template. Two activities refer to one through `type_claude_artifact_id`, which becomes the context column.

- `claude_artifact_type_default_updated` marks a change to the organization's default artifact for a type. The subject, `claude_artifact_id`, depends on `action`: for `"set"` it is the artifact made the default, and for `"cleared"` it is the artifact that was the default until then. A third value, `"unspecified"`, also exists, and `scope` is `"org"` or `"unspecified"`.
- `claude_artifact_type_pin_updated` marks an artifact pinned or unpinned for a type, for instance a design system that every member then sees in their picker. Its `action` is `"pinned"`, `"unpinned"` or `"unspecified"`.

The dashboard should not label these rows as edits, since neither named artifact is modified. Type pin rows should stay out of any access-change view, because pinning leaves unchanged who can open the artifact.

**Chat activities.** For Claude.ai chats, the subject is `claude_chat_id` (such as "claude_chat_01HX...").

- `claude_chat_created` records a user creating a chat, and `claude_project_id` (such as "claude_proj_01HX...") gives the project it was created in, if any.
- `claude_chat_deleted` records a deleted conversation, with `claude_project_id` for the project it belonged to, if any.
- `claude_chat_deletion_failed` records a deletion request that failed and needs a status separate from successful deletions.

The context column must be nullable, because `claude_project_id` is optional on both the created and deleted activities.